Each tool call in Claude Managed Agents (beta) can be let through, held until you approve it, or evaluated by the server. Server evaluation, the value `auto`, is advised for most tools. Holding for approval, `always_ask`, fits a tool with irreversible effects outside the sandbox, or one that should not fire on the strength of relayed end-user text or tool-result text alone. Letting calls through is `always_allow`. The field holding this choice is `permission_policy`, spelled `permissionPolicy` in the Java and PHP SDKs and `PermissionPolicy` in C# and Go.